**Finding the URLs inside an MCP `-32042` error**

A client whose request failed because the user must first visit an external page needs to know which page. The error object supplies that as an array of entries, each in URL mode and each carrying an `elicitationId`; form mode entries are not permitted.

```json
{"code": -32042, "message": "This request requires more information.", "data": {"elicitations": [{"mode": "url", "elicitationId": "...", "url": "...", "message": "..."}]}}
```

That array is `error.data.elicitations` of `URLElicitationRequiredError`, specified in Model Context Protocol proposal SEP-1036, created 2025-07-22, whose text does not reflect changes made after finalization.